Noor's farm-advice agent already looks up temperatures, and growers now ask about rain as well. She has written a second function and assumes she must set up another server to hold it.

One server is enough. An in-process MCP server in the Claude Agent SDK, the wrapper that makes custom tools available to Claude from inside the application, holds as many tools as its `tools` array lists. She replaces the earlier server definition with one naming both the temperature tool and the precipitation tool.

Python:

```python
weather_server = create_sdk_mcp_server(
    name="weather",
    version="1.0.0",
    tools=[get_temperature, get_precipitation_chance],
)
```

TypeScript:

```typescript
const weatherServer = createSdkMcpServer({
  name: "weather",
  version: "1.0.0",
  tools: [getTemperature, getPrecipitationChance]
});
```

The array entries are the tools defined with `@tool` in Python or `tool()` in TypeScript. To pre-approve both, she lists each fully qualified name in `allowedTools` or uses the wildcard `mcp__weather__*` when the server's key is `weather`.